Margins are thin at a startup selling an agent that refactors legacy accounting scripts, and the founder asks whether Claude can simply work less hard on each job.

The effort level on Claude Platform is that control, and it is a real tradeoff. Lower effort gives faster responses, and on long coding tasks Anthropic measured `medium` at about 30% to 52% cheaper than `high`, and `low` at about two thirds cheaper. Quality can fall a long way: scores dropped by up to 34 points depending on the task and the model, though by only 3.3 points on one research agent.

Since the loss varies that widely, the founder should pull tasks from production logs, write outcome checks such as "tests pass", run each effort level, and plot score against cost per task before changing the setting in production.